**Download Code Artifact Content** is an endpoint of Anthropic's Compliance API, called as `GET /v1/compliance/apps/code/artifacts/{artifact_id}/content`. It streams the current content of one Artifact as the response body. The body arrives in chunks, and the response has no `Content-Length` header. The path parameter `artifact_id` is a tagged ID such as `cart_abc123`.

```bash
curl https://api.anthropic.com/v1/compliance/apps/code/artifacts/$ARTIFACT_ID/content \
    -H 'anthropic-version: 2026-10-21' \
    -H "Authorization: Bearer $ANTHROPIC_COMPLIANCE_API_KEY"
```